**`Read-only file system` from Git in a Claude Desktop SSH remote session**

A message such as `Unable to create '<path>/.git/index.lock': Read-only file system` appears when Git commands run in a Claude Desktop SSH remote session that was opened in a subfolder of a repository, on a Linux host where the organization's policy sandbox runs. Have the user start a new session at the top of the repository. Two similar cases are handled separately: an `allowedWorkspaceFolders` entry with `mode` set to `ro`, and a message containing `unable to unlink old`.